**The Artifacts capability in Enterprise custom roles**

Artifacts is a capability that admins grant through custom roles on Claude Enterprise plans. It covers creating artifacts from chat on the web and in Claude Desktop, creating and publishing artifacts from Claude Code and Cowork, and sharing chat and Cowork artifacts within the organization. Artifact apps (beta) have no separate capability, so users in custom roles without Artifacts can't use them.